A regional logistics company on a Claude Enterprise plan has dispatchers, accountants and planners who each open new chats on whatever model they happened to pick once. The IT lead has been emailing instructions on which model to choose, and few people read them.

The default model setting handles this. It lets an Enterprise plan organization choose the Claude model that new conversations start on, either as one default for everyone or as different defaults for specific custom roles. The controls are in Organization settings > Models. Three kinds of people can manage them: Primary Owners, Owners, and members whose custom role grants the Identity & Access permission. If the IT lead is neither kind of owner, a custom role with that permission is the way to get access.